Marisol builds a tutoring app that stores each conversation and resends it on every turn, including the thinking blocks Claude produced earlier. She suspects some of those blocks never reach the model, and her workaround is to compare token counts by hand.

The beta Messages API (`POST /v1/messages`) on Claude Platform can report this directly. The `BetaMessage` response has an optional field, `input_transformations`, which lists changes the API made to the request's input before showing it to the model. It also lists blocks that failed a binding check but were left unchanged. A binding check tests a block against the model, conversation, organization or end user it was created for. The array holds one entry per block, in request order, so Marisol can walk through it alongside her `messages`. She needs this header to receive it:

```
anthropic-beta: thinking-binding-controls-2026-08-01
```